The algorithmic-art skill lives at `skills/algorithmic-art/SKILL.md` in anthropics/skills, Anthropic's GitHub repository of skills for Claude. A skill is a folder of instructions, scripts and resources that Claude loads for a specialized task. This one is for creating algorithmic art using p5.js, with seeded randomness and interactive parameter exploration. Its description names the requests that call for it: creating art using code, generative art, algorithmic art, flow fields, or particle systems.